A short thinking summary from Claude Sonnet 5.5 can stand for much longer reasoning. Requesting extended thinking on the Claude API with `"display": "summarized"` returns condensed text, so measuring that text does not reveal the thinking tokens spent. The number that covers all of the thinking, together with the final answer, is `output_tokens` on the response's `usage` object in the Anthropic Python SDK.

```python
import anthropic

client = anthropic.Anthropic()
response = client.messages.create(
    model="claude-sonnet-5-5",
    max_tokens=16000,
    thinking={"type": "adaptive", "display": "summarized"},
    output_config={"effort": "xhigh"},
    messages=[{"role": "user", "content": "List every valid ordering of the five talks."}],
)
print(response.usage.output_tokens)  # full thinking plus final answer
```